Searching a Word file's XML for a phrase plainly visible on the page often finds nothing. Word breaks text into many `<w:r>` runs, for reasons such as revision ids and spell-check markers, so the words may not sit together in `word/document.xml`. Joining neighbouring runs that share the same formatting makes the text findable without altering what the document says or how it renders. Anthropic's docx skill does this with `merge_runs.py`, which can be pointed at an unpacked folder or run on the file itself as `python scripts/merge_runs.py doc.docx -o merged.docx`.